A logging wrapper written for OpenAI might treat a version header and a processing-time header as mandatory on every response. Pointed at the Claude API, that wrapper finds both absent on every call, so it has to tolerate their absence. The cause is Anthropic's OpenAI SDK compatibility layer, through which official OpenAI SDKs reach Claude: it does not send `openai-version`, and it does not send `openai-processing-ms`.